Marcus is drafting a budget for his startup's coding assistant. His notes call Sonnet 5's price a temporary offer, so he added a padding row to the spreadsheet for the day the promotion ends.

His notes predate Claude Code 2.1.243 (August 25, 2026). That release updated the `/model` picker and the bundled `claude-api` skill to show Sonnet 5's pricing of $2/$10 per Mtok (million tokens) as its standard list price rather than a limited-time promo. Marcus can see this by running `/model` in Claude Code 2.1.243 or later and reading the Sonnet 5 entry. For his spreadsheet, he can record $2/$10 per Mtok as the standard list price that Claude Code showed for Sonnet 5 as of that release and drop the "temporary" label.